**Q: Minimum Claude Desktop version for usage tags on 3P?**

There are two thresholds for this beta feature, which lets users label work so that you can see its cost. Usage tags in Claude Desktop on 3P require version 18.57950.1 or later. Version 19.28495.1 or later is needed for three further things: tags on chats, sessions, and scheduled tasks; tags on Code sessions over SSH or in WSL; and the `header` field, which sends a tag's value to your model provider. Versions before 19.28495.1 ignore the `chatsAndSessions` and `header` fields of a tag, so setting those fields has no effect on computers that haven't been updated.